**After archiving a session, or after a failed start**

Archiving or deleting a session on a Claude Code self-hosted environment (public beta on Team and Enterprise plans) can leave its runner process with nothing to do, so the runner exits, and a plain restart is enough. A session that never managed to start, for instance because of a git error about missing HTTPS credentials, can end the runner too, but here the underlying problem must be resolved before the restart. In either case the runner's log records `[runner:exit] account workload drained — exiting`.